# Decision guide: which status message fits which indicator

The TypeScript Agent SDK streams several messages with `type: "system"` that describe what a session is doing. Choose by the question the interface has to answer.

| Question | `subtype` | Type | Requirement |
|---|---|---|---|
| How far along is this task? | `task_progress` | `SDKTaskProgressMessage` | A running subagent or background task |
| What is running in the background? | `background_tasks_changed` | `SDKBackgroundTasksChangedMessage` | Claude Code v2.1.203 or later |
| How much thinking so far? | `thinking_tokens` | `SDKThinkingTokensMessage` | Claude Code v2.1.153 or later |
| What state is the session in? | `session_state_changed` | `SDKSessionStateChangedMessage` | `CLAUDE_CODE_EMIT_SESSION_STATE_EVENTS=1` |

**For a row of per-task counters**, use `task_progress`. It repeats periodically with `task_id`, `description` and `usage` (`total_tokens`, `tool_uses`, `duration_ms`), and it may add `run_id`, `tool_use_id`, `subagent_type`, `last_tool_name` or `summary`.

**For a roster of live work**, use `background_tasks_changed`. A task starting, completing or being killed triggers it. So does the backgrounding of a foreground agent, or a change to a task's `description`, `ambient` or `parent_task_id` field.

**For a thinking meter**, use `thinking_tokens`, which is sent while Claude is producing a thinking block, even a redacted one. `estimated_tokens` is the running estimate for the current block, and `estimated_tokens_delta` is what this frame added. Both numbers are estimates intended for progress display.

**For an overall session badge**, use `session_state_changed`, which arrives only after the environment variable above is set. Claude Code may report one state repeatedly, so each message tells you the current state and does not necessarily mark a transition.